**One slow workflow among many quick ones**

A translation agency's portal creates a Claude Managed Agents session for every job. Most jobs are single paragraphs that finish fast. Book-length jobs call a tool that runs for minutes, and project managers want to keep chatting with the agent during those. The developer asks whether background tool work can apply to the long jobs alone.

It can, because async tools are turned on for one session, at the moment you create it. Async tools let the agent respond and keep working while its tool calls run. For a book-length job, include this field in the session creation request:

```json
{
  "async_tools": {"type": "enabled"}
}
```

Sessions for short jobs can leave it out. Async tools are in beta on select models and require the beta header `managed-agents-2026-04-01`.